**Where `environment_archived_error` appears**

The string `"environment_archived_error"` is the error type shown in the example record of a Managed Agents deployment run on the Claude API. It is the value of a `type` member and is paired with a `message` member:

```json
{
  "message": "message",
  "type": "environment_archived_error"
}
```

A deployment run is the record of one deployment execution. The beta Get Deployment Run endpoint places this two-member object in the response field called `error`.